**Questions and answers: Ross McNairn of Wordsmith on legal AI**

*Who is Ross McNairn?*
He is the founder and CEO of Wordsmith, a legal technology company whose platform has Claude at its core. McNairn is a former lawyer turned CTO. Anthropic's case study of Wordsmith says the company serves thousands of legal teams, with Fortune 500 companies and leading technology firms among them.

*What was wrong with earlier tools?*
The case study says legal documents demand precise formatting, specific language and contextual understanding, and that existing solutions produced "homogenized" documents that looked AI-generated rather than professionally crafted. McNairn put it this way: "Not all AI is created equally when you're a lawyer and you care about the output."

*What does he count as useful output?*
An average, homogenized NDA (non-disclosure agreement) is not that helpful, he said. A draft that structurally understands the blueprint of a good legal document puts the user in "a whole different league of usefulness."

*What does the platform do in practice?*
It takes email bundles with hundreds of pages of contracting data, deconstructs the agreements, analyzes them against 300-point playbooks and scrapes linked documents. The result is a set of fully marked-up Word documents, which the case study reports as having high-90% accuracy.

*Where does he think in-house legal is heading?*
McNairn predicted that it will become "the tendrils that spread through the entire company and accelerate every single team." If a company had a lawyer on demand, personalized and controlled for that company, he said, the role of legal could be 100x more impactful than it currently is.